**Q: I'm embarrassingly behind on bank recs, several months' worth. Does Claude have to finish one month before it touches the next?**

No. When you are catching up on several months of reconciliation in Claude Cowork, Claude can coordinate parallel workstreams, which means it works on more than one month at the same time. It can analyze January while also working on February, for example. Give Cowork access to the folder with your bank statements and chart of accounts by selecting **Work in a folder** in the chat bar, then say what you want back: a reconciliation report, correcting journal entries, or both.